Step 0 of the pia-generation skill, in Anthropic's claude-for-legal privacy-legal plugin, is titled "Is a PIA needed?", where PIA means Privacy Impact Assessment. Claude is told to do two checks. First it reads the trigger criteria in the plugin's config CLAUDE.md, which are the team's house answer. Then it researches the currently operative mandatory-assessment triggers for each regime in the regulatory footprint: GDPR/UK GDPR DPIA triggers, CCPA/CPRA risk-assessment triggers, other US state data-protection assessment triggers, and sectoral regimes.